A workspace's attached user profile on Claude Platform is fixed: you can't change it to another profile. Files and other data don't move between workspaces either. So when you replace the user profile of an end customer who stays with you, begin by setting up a new workspace for the new profile and moving their requests there. Archive the old workspace and delete the old profile after that.